A buyer brought a colleague along to this morning's meeting with Tobias, who sells restaurant equipment. Tobias has never entered the colleague into his customer records and wonders whether he must do so by hand before recording the meeting.

In the log-call example of the crm-autopilot skill, from Anthropic's small-business plugin, Claude handles this. Each external attendee is looked up in HubSpot by email address. For one who doesn't exist, Claude announces the creation before writing. The sample wording is:

> "Ben Rivera (ben.rivera@acme.com) isn't in HubSpot. Creating the contact and associating to the Acme Q2 Expansion deal."

Claude then creates the contact with `email`, `firstname: Ben`, `lastname: Rivera` and `company: Acme`, and associates it to the deal. The company value is inferred from the email domain, `acme.com` in the sample. For Tobias's new attendee, the company would likewise come from the address on the invite.